The lead of a mobile app team has a saved Claude Code prompt for the app's test routine. Everyone on the team should have it, but it makes no sense outside this one codebase.

A project command fits the case. The command-development skill in Anthropic's plugin-dev plugin describes project commands as slash commands (prompts in Markdown files) stored in `.claude/commands/`. They are shared with the team and available only in that specific project, which suits team workflows and project-specific tasks. In `/help`, they are labeled "(project)".

The lead can save the prompt as `.claude/commands/test.md`, which defines `/test`. The skill also notes that `.claude/commands/` is a legacy format and that new skills should use `.claude/skills/<name>/SKILL.md`. The two formats load identically.